**Plan review: an automation proposal for `/claude-api hillclimb`**

A teammate drafted this plan for iterating on a Claude-powered app against a fixed eval, with each round's files in a directory `vN/`:

> 1. Run each round as a one-shot headless `-p` job, with the eval in the background.
> 2. Allow a broad set of shell commands for the session; the harness-integrity gate will protect us.
> 3. Add `--approve-harness` to the runner command so it never exits early.
> 4. Treat the completion notification as success.

**Item 1.** Background work is stopped when a one-shot `-p` run ends, so the eval has to run in the foreground there. Backgrounding is fine in an SDK session that stays open.

**Item 2.** The allowlist entry is the loop's security boundary, because whatever the allowed command executes does so under the user's standing approval. Restrict it to the single runner command and pin dependencies (a lockfile, `npm ci`). The gate only detects changes. It cannot restrain an agent that has the user's write access; allowlist scope does that job.

**Item 3.** The eval scaffold's runner hashes itself, any lockfile next to it or in the directory it runs from, and the files in `_state.json.harness_paths`. It exits 2 if that hash differs from the one last recorded with `--approve-harness`. The stop is intended: an edit to a listed harness file waits for the user to see the diff and approve. Only the user runs that flag, never an unattended round.

**Item 4.** Confirm on disk that `vN/results.jsonl` has N×R rows (cases times repetitions) and that `vN/summary.json` exists.